Keeping a Slack channel's sessions and memory in Claude Tag while dropping it from your Terraform configuration means avoiding a destroy. The same holds for a Bundle that should stay attached to its channel or workspace. You don't need to switch off `deletion_protection` for this. Use a `removed` block, or run `terraform state rm` and only afterward delete the resource block. Claude Tag's API is a beta offered to Claude Enterprise organizations only.